**The Handoff Contract of the Zoom Plugin's Router**

The partner-built Zoom plugin in the anthropics/knowledge-work-plugins repository is a Claude plugin for planning, building and debugging Zoom integrations. Its `zoom-general` skill includes a routing-implementation reference that describes how a complex, free-form developer query is passed to more specialized skills. The router's result is a JSON object called the handoff contract.

The contract has six fields. `primarySkill` names the skill that leads the work, and `chainedSkills` lists the skills that accompany it. `confidence` is a number, `rationale` records how the decision was reached, `needsClarification` holds follow-up questions, and `warnings` flags conflicts in the query.

The reference illustrates the shape with this sample output:

```json
{
  "primarySkill": "zoom-meeting-sdk",
  "chainedSkills": ["zoom-oauth", "zoom-rest-api", "zoom-webhooks"],
  "confidence": 0.9,
  "rationale": [
    "primary=zoom-meeting-sdk",
    "signals={\"meetingEmbed\":true,\"restApi\":true,\"webhooks\":true,...}",
    "chained=zoom-oauth,zoom-rest-api,zoom-webhooks"
  ],
  "needsClarification": [],
  "warnings": [
    "mixed SDK + REST intent; keep SDK as primary and use REST only for resource workflows"
  ]
}
```

In this illustrative case the query carries three visible signals, which are keyword-detected flags for intent: meeting embed, REST API and webhooks. It is routed to `zoom-meeting-sdk`, with OAuth, REST and webhook skills chained behind it. Confidence is 0.9, and no follow-up question is asked.

The single warning appears because the query mixes SDK intent with REST intent. The router keeps the SDK skill in the primary position and confines REST to resource workflows.